# What the preserved-thinking prefix check compares on the Claude API

A `thinking` block returned by the Claude API carries a `signature` that records the model that produced it, the conversation record and the previous thinking block. When a client replays the block, two tests run in order. The *model check* asks whether the current model reads blocks from the producing model. The *prefix check* then asks whether the conversation before the block is unchanged.

Much of a request lies outside the compared prefix. Today the prefix check does not look at `max_tokens`, `temperature` or other sampling parameters, `tool_choice`, `metadata`, `stop_sequences`, `stream`, `service_tier`, `output_config` (effort included), or the `thinking` configuration. A client can change any of them between turns and the earlier thinking still passes.

The `model` field is excluded as well, but it is not ignored altogether. A new model never counts as an edit to the prefix. It is handled by the model check, whose result is reported as `model_binding_mismatch`.

HTTP request headers are also outside the prefix, with one exception. Some betas make the API inject a tool on the server side, as with code execution or the web-search fallback. Such a header alters the tool set even though the JSON body is identical to the previous one, so it needs attention when a conversation is compared turn by turn.

Finally, the check is evaluated on the request in the form the client sent it. Server-side compaction, context editing, thinking clearing and text that the API injects itself all add or rewrite content on the server, and none of these operations causes a prefix failure.